An archived workspace and a newly created one is what the Anthropic Terraform provider (public beta) produces when someone rewrites just the resource type and `deletion_protection` is off. If `deletion_protection` is on, the plan fails instead. Neither outcome moves the workspace. The edit in question is swapping `anthropic_workspace` for `anthropic_beta_workspace` in the `resource` block and changing nothing else. A real move uses a `removed` block with `lifecycle { destroy = false }` together with an `import` block, or, before Terraform 1.7, `terraform state rm` and `terraform import`.